**Reading error -32022 in an MCP log**

Aisha is on call for a ticket-booking assistant and finds code `-32022` in the logs of its Model Context Protocol (MCP) client. A teammate suggests matching on the message text and guessing another version.

No guess is needed. In MCP revision `2026-07-28`, `-32022` is the code of `UnsupportedProtocolVersionError`, a JSON-RPC error with structured `data`:

```json
{
  "jsonrpc": "2.0",
  "id": 1,
  "error": {
    "code": -32022,
    "message": "Unsupported protocol version",
    "data": {
      "supported": ["2026-07-28", "2025-11-25"],
      "requested": "1900-01-01"
    }
  }
}
```

The `requested` value is the version that the request asked for, and `supported` lists the versions the server implements. Here the client asked for `1900-01-01`, while the server speaks `2026-07-28` and `2025-11-25`. Aisha reads `error.data.supported`, chooses a version her client also supports, and retries.